**I'm parsing Claude API streams, and I wrote down that a text `content_block_delta` event requires `type` and `text`. Is that right?**

Not according to the reference answer in the evaluation set of the Claude Cookbook guide "Retrieval augmented generation" (July 2, 2024). It gives the two required fields of a streaming `content_block_delta` event for text as `index` and `delta`. The `type` and `text` you noted sit one level down, nested inside `delta`.

Treating that pair as the required top-level fields is a mistake, because it drops `index` and lifts the nested fields out of place. A generated answer in the guide's recorded run made exactly this error, and the judge, Claude 3.5 Sonnet, marked it incorrect as a structural difference and not a wording variation.